Every so often, the developer of a wedding-planning site replaces the GitHub token her tools use, and she wants a short Python helper that hands the new one to an agent already at work.

Claude Managed Agents supports this as token rotation on a running session. The job takes two calls: look up the ID of the mounted repository resource, then update that resource.

```python
listed = client.beta.sessions.resources.list(session.id)
repo_resource_id = listed.data[0].id

client.beta.sessions.resources.update(
    repo_resource_id,
    session_id=session.id,
    authorization_token="ghp_your_new_github_token",
)
```

The resource ID goes first as a positional argument, while `session_id` and `authorization_token` are keywords. `listed.data[0]` picks the first resource in the list. The replacement should be a fine-grained personal access token with the minimum permissions needed. GitHub access is a beta feature that requires the header `managed-agents-2026-04-01`.